`EffortLevel` is a public type alias for the strings that name Claude effort levels: `"low"`, `"medium"`, `"high"`, `"max"` and `"xhigh"`. The Claude Agent SDK for Python added it in version 0.2.82 and exported it from the package root, which made it available to downstream SDK wrappers and for type annotations.

```python
from claude_agent_sdk import EffortLevel

level: EffortLevel = "medium"
```